An on-call engineer at a holding company sees "not found" alerts from a job that syncs Claude transcripts across subsidiaries. He wants to know which causes to check. The job calls the Compliance API's remote session messages endpoint, `/v1/compliance/apps/sessions/remote/{session_id}/messages`, which is available to Claude Enterprise organizations.

That endpoint returns 404 Not Found in several cases. The session's status may be `pending`. The session may not exist, or it may have been deleted. It may also belong to an organization that the Compliance Access Key cannot read. A 404 therefore does not prove that the ID is wrong or the session is gone. His runbook should list each possibility: check whether the session is `pending`, confirm the ID, consider deletion, and verify that the key can read the session's organization.